`thinking: {"type": "enabled", "budget_tokens": N}` requests manual extended thinking, the legacy thinking mechanism of the Claude API. N is a target for the tokens Claude uses to think, not a strict cap. It covers the full thinking, not the summary that the response returns. Unless interleaved thinking is used, N must be less than `max_tokens`, which leaves room for the response. Claude 4.7 and later models return a 400 error for this setting. This request uses Claude Opus 4.6:

```json
{
  "model": "claude-opus-4-6",
  "max_tokens": 16000,
  "thinking": {"type": "enabled", "budget_tokens": 8000},
  "messages": [{"role": "user", "content": "Audit this scheduling algorithm."}]
}
```